**Handing prompt updates to Claude Code**

Developers who would like help revising prompts for Claude Opus 5.6 can have Claude Code do the editing. The request supplies the URL of the Opus 5.6 prompting guide and ends with an instruction that restricts fixes to behaviors the developer has confirmed. It is entered through the `/claude-api` command:

```text
/claude-api update my prompts for claude-opus-5-6 using https://platform.claude.com/docs/en/build-with-claude/prompt-engineering/prompting-claude-opus-5-6. Only fix behavior that I confirm.
```